To work out where an uploaded Agent Skill's files land in Claude's code execution container, open its `SKILL.md` and read the `name` in the frontmatter. If it says `dcf-model`, the files are copied to `/skills/dcf-model/`, even when the request selected the Skill by an ID like `skill_01AbCdEfGhIjKlMnOpQrStUv`. Pre-built Skills are named the same way, so the Anthropic PowerPoint Skill ends up under `/skills/pptx/`. The Claude Messages API path template is `/skills/{skill-name}/`.